By 02:00 local time each night, or on the same cadence as the MES (manufacturing execution system) files, a plant using Anthropic's Claude for Manufacturing plugin without a live maintenance connector should have a new file sitting next to those MES files in its export folder. The spec handed to IT calls for comma-delimited UTF-8 CSV with a header row and text fields in quotes, dated the day it was exported and named `cmms_maintenance_<YYYY-MM-DD>.csv`. That file is the maintenance export.